# Decision Guide: Can Your Server Be Published to the MCP Registry?

The MCP Registry, currently in preview, is the official metadata repository for publicly accessible Model Context Protocol (MCP) servers. Work through these questions before publishing your server's metadata.

**1. Does the source code have to be open?**
No. Open-source and closed-source servers are both supported.

**2. Can the public install or reach the server?**
One of two conditions must hold:

- The installation method is publicly available, such as an npm package or a Docker image on a public registry.
- The server itself is publicly accessible, such as a remote server that is not restricted to private networks.

**3. Is the server private?**
A private server is one that only a narrow set of users can access, and the MCP Registry does not support it. A server on a private network like `mcp.acme-corp.internal` is private. So is one installed from a private package registry:

```bash
npx -y @acme/mcp --registry https://artifactory.acme-corp.internal/npm
```

For these servers, the recommended route is to host your own private MCP registry and add them there.

**4. Do you own the namespace in the server's name?**
Names follow a reverse DNS format, like `io.github.username/server` or `com.example/server`, which ties them to a verified GitHub account or domain. Only the legitimate owner of that account or domain can publish under the namespace. This namespace authentication ensures that servers come from their claimed sources.

**5. Is your package registry supported?**
If your package lives on a public registry that the MCP Registry does not support, that may change, since more package registries may be added in the future based on community demand. Anyone interested in building support for one can open an issue on the modelcontextprotocol/registry GitHub repository.